# Claude Platform and Claude Platform on AWS: two differences for EFS buckets on Amazon S3

Customer-owned storage for Enterprise Frontier Safeguards (EFS, in beta) follows mostly the same rules for an Amazon S3 bucket on both platforms. The deadline for recovering data and the end of a bucket's life are where they part.

| Topic | Claude Platform | Claude Platform on AWS |
| --- | --- | --- |
| Sealed Safety Data not recovered after a write failure | Deleted about 72 hours after it was sent | The time can be shorter |
| When **Draining** ends | When you delete the storage destination or select the bucket again | A destination that a workspace has used can't be deleted, so it keeps showing as **Draining** |

**Recovery deadline.** On either platform, a write failure lasting more than about an hour calls for a prompt message to your Anthropic account team, a quick restore of the bucket, and another message once it works. Anthropic must then run a recovery, with no guarantee of success. Because the window on Claude Platform on AWS can be shorter than 72 hours, report the failure there the moment you see it.

**End of life.** A bucket shows as **Draining** when no workspace uses it now but one did before. The status never clears on its own. While it lasts, the bucket, its versioning, its lifecycle rules, its KMS key and its IAM roles all stay in place. If you can't delete the destination, talk to your account team before removing Anthropic's access.

A retired bucket, and Anthropic's access to it, must be kept until all its contents are past the retention period and it has left the **Storage destinations** list. Some objects remain in it afterward. On Claude Platform on AWS, plan to keep both the bucket and the access.